Visitors to an aquarium can chat with a guide that reads feeding times from the staff's remote tool server. That server also offers tools for rescheduling feeds and ordering supplies, which the public guide should not have. Building a second, smaller server looks like the only way out.

The Claude API's beta MCP connector (flag `mcp-client-2025-11-20`) handles this inside the `mcp_toolset` entry, the item in `tools` that references a remote MCP server by name. Two optional fields control its tools. `default_config` sets defaults for all of them, and `configs` overrides individual tools, keyed by tool name. A `default_config` of `{"enabled": false}` gives allowlist mode: the tools start off, and overrides bring back the wanted ones.

```json
{
  "type": "mcp_toolset",
  "mcp_server_name": "aquarium-ops",
  "default_config": {"enabled": false},
  "configs": {"get_feeding_times": {"enabled": true}}
}
```